Hollis asked Claude Code to add pagination to a report page, and it rewrote the database query in a way he didn't want. He replied "no, not like that" three times, and each new attempt still resembled the first.

Replying with corrections keeps the wrong attempt in the conversation's context, where it can anchor later answers. Rewinding usually works better. Rewinding steps the conversation back to before the bad turn, and Hollis can do it by pressing Esc twice or by running:

```text
/rewind
```

Once he is back before the turn that went wrong, he rephrases the prompt with more specifics. Here he might say that the existing query stays unchanged, that each page shows 50 rows, and which file holds the report view.